**The `retry-after` header (Anthropic Python SDK)**

`retry-after` is a response header that sets the pause between retry attempts in the Anthropic Python SDK. When a Claude API response includes it, the SDK waits as long as the header says before trying again. Otherwise the SDK uses a short exponential backoff, a delay that grows from one attempt to the next. The header governs timing, while the number of retries comes from the `max_retries` option, which defaults to 2.